**Signing out of Claude Code in a container also signed out my host**

*Question:* I mount `.credentials.json` from my laptop into a dev container. I assumed signing out inside the container would only affect the container, but my laptop is signed out too. Is that a bug?

*Answer:* It's intended behavior. Claude Code 2.1.348, released December 15, 2026, changed signing out in a container that mounts `.credentials.json` so that it also signs out the host. There is a second effect to plan for: the host's saved plugin secrets are erased as well. Before you sign out in such a container, expect to sign in again on the host and to find its saved plugin secrets gone.